"What number goes here?" reads a comment in the shell scripts of an aquarium supply shop. One script asks Claude for a fish-care tip and waits for the whole reply, and another shows a long tank-setup guide as it arrives. The developer wants a known starting point for the model name and the output limit in each.

Anthropic's cURL examples for the Claude Messages API offer one. They use the model `claude-opus-5-6` throughout, with `"max_tokens": 16000` for ordinary requests and `"max_tokens": 64000` for the streaming request, the one that sets `"stream": true` and returns Server-Sent Events. Following that pattern, the shop's two JSON bodies look like this:

```json
{"model":"claude-opus-5-6","max_tokens":16000,"messages":[{"role":"user","content":"One tip for keeping guppies"}]}
```

```json
{"model":"claude-opus-5-6","max_tokens":64000,"stream":true,"messages":[{"role":"user","content":"Write a tank setup guide"}]}
```

Both bodies are sent to `https://api.anthropic.com/v1/messages`.